**Archive Tunnel**

Archive Tunnel is a deprecated endpoint in the Claude API's organization MCP Tunnels group, which is documented in the beta organization part of the API reference. Its HTTP method is POST. Its path starts with `/v1/organizations/tunnels`, continues with the `{tunnel_id}` placeholder for the tunnel's ID, and ends in `/archive`.

```
POST /v1/organizations/tunnels/{tunnel_id}/archive
```